**A couple of my engineers use Claude all day long. What can I do as an admin on the Claude Team plan if their seats don't include enough usage?**

You can buy more. Anthropic's January 28, 2026 announcement of updates to the Claude Team plan says that if power users need even more usage, admins can purchase additional capacity for their team. The purchase is described as something admins do on the team's behalf. It comes in addition to the usage already included in seats: each Team seat includes more usage than the Claude Pro plan, and premium seats include five times the usage of standard seats.